**For the Skills Cookbook's example datasets, I assume CSV is for tables, JSON is for structured data, and files should stay small. Correct?**

Yes, that matches the guidance in `skills/CLAUDE.md`, the guide for the Skills Cookbook in anthropics/claude-cookbooks. It says to use CSV for tabular data and JSON for structured data, and to keep file sizes reasonable, meaning under 100KB.

Three more points come with those rules. The data should be realistic financial data and belongs in the `sample_data/` directory. Files should include headers and proper formatting. Notebooks should reference the data with pandas.